Amara's script renames agent sessions on Amazon Bedrock and always includes the spending limit field, sometimes empty. Every call fails with a 400 error mentioning `budget`, the new names never appear, and her retry loop gets nowhere.

This is how Claude Managed Agents on Amazon Bedrock (beta) responds when the service does not support the `budget` field of Update Session (`POST /anthropic/v1/sessions/{session_id}`). The request fails with a 400 error that names `budget`, even when the value is `null`, and nothing in it is saved. Retrying does not help. This body fails in that case:

```json
{"title": "Claim 2291", "budget": null}
```

Amara sends the request again with the field left out entirely:

```json
{"title": "Claim 2291"}
```

The title change can then be made, and the session's budget, its enforced spend ceiling, stays as it was.